For a standard video application on Windows, the Zoom plugin's video-rendering example recommends letting the Zoom Video SDK do the drawing. The application supplies a window, and the SDK renders the video directly to it. That recommendation comes from `video-rendering.md` in the Zoom plugin of Anthropic's `knowledge-work-plugins` repository, and it is stated for standard video applications specifically. The interface that works this way is called the Canvas API.